**Since read-only mode blocks attaching ordinary Bundles to channels, I figured nobody could hand Claude extra access in a channel by name-matching or similar. Am I missing something?**

Yes: channel rules. In Claude Tag, a channel rule applies a Bundle in many channels at once, and read-only mode doesn't cover channel rules. A person who sets one can still give Claude a Bundle's access in a channel, even though attaching an ordinary Bundle directly to that channel would be refused.

If you are reviewing what Claude can use in a channel while the mode is on, count channel rules alongside direct attachments. Read-only mode belongs to the Claude Tag API, which is in beta and offered to Claude Enterprise organizations only.